"If the audit runs for six hours in the background, where does the output end up?" An operations lead at a retail chain asked this while planning an inventory agent on Claude Managed Agents. The audit is a call to an MCP server, and he needs to understand how the agent gets the findings.

With MCP Tasks, which Anthropic announced in beta on December 9, 2026, the output returns to the agent. An MCP Task is a background job in which an MCP server runs a call for up to 24 hours. When the task finishes, its result goes back to the agent. Until then, the agent keeps working and replying to messages.

For his audit to run this way, the session is created with `async_tools` set to `{"type": "enabled"}`, and the server supports the MCP Tasks extension and protocol version 2026-07-28.